# Adding Resumable Messages to an existing tool-using agent

An agent that already calls tools on the Claude API needs several changes when its requests enable Resumable Messages, the beta feature (header `resumption-2026-10-08`) that lets a turn pause and then continue with a resumption token. Once a request enables it, the resumption rules replace the steps that other features give for the same stop, so revisit the existing stop handling.

**Change 1: wait before running client tools.** Client tools are the ones your application executes. A pause can land in the middle of a tool call, and such an incomplete call must not be parsed or run. For as long as the turn keeps pausing, return each complete `tool_use` block together with the other complete blocks and attach no `tool_result`. Execution starts only when `stop_reason` is `tool_use`.

**Change 2: collect calls across the turn.** Code that reads `tool_use` blocks from the latest response alone will miss work. One turn can now span several responses, and the final one might hold no `tool_use` block at all. Gather the calls from every response of the turn and run them, apart from skipped calls.

**Change 3: drop the token when reporting results.** Put one `tool_result` for each call that you ran into a new `user` message. The request keeps the feature on and carries no token:

```json
"resumption": {"type": "enabled"}
```

**Change 4: track the container.** If any response of the turn returned a `container` object, store its ID, overwrite it whenever a newer one arrives, and send the latest ID on each resuming request.